**Questions from a team adding App Engine to an existing Claude API federation**

A team already calls the Claude API from Cloud Run through Workload Identity Federation (WIF), in which a workload trades a Google-signed identity token for a short-lived Claude access token. It now wants an App Engine service written in TypeScript to do the same.

*Does App Engine need its own federation issuer?* No. The issuer for `https://accounts.google.com` that the team already registered serves Cloud Run, Compute Engine, Cloud Functions, App Engine, and GKE with Workload Identity alike. A federation rule is what tells one workload from another. GKE pods that use the cluster's own OIDC issuer are a separate pattern with a cluster-specific issuer.

*What should the new rule check?* It should match two claims of the Google service account attached to the App Engine service. The `email` claim holds the readable address, and `sub` holds the numeric unique ID. Google never hands that ID out twice, so an account that is deleted and recreated under the same address cannot satisfy a rule that pins `sub`.

*Where are these resources created?* In the Claude Console, the Workload identity page at `platform.claude.com/keys/workload-identity` has a **Connect workload** button. Choosing the **Google Cloud** tile starts a wizard that covers the issuer, the Anthropic service account and the rule. The Admin API accepts the same values.

*How does the TypeScript client get its token?* The TypeScript SDK's option is `identityTokenProvider`, the counterpart of `identity_token_provider` in Python. The other names are `identityProvider` (PHP), `IdentityTokenProvider` (C#), `option.WithFederationTokenProvider()` (Go), `IdentityTokenConfig` (Java) and `.identity_token()` (Rust). With it set, the SDK runs the exchange and refresh loop. Where the option takes a provider, supply one that returns a fresh token from the metadata server.